**Worked Example: Choosing Between a Native and a .NET Zoom Video SDK Client**

A team plans a Windows video client on the Zoom Video SDK for Windows and consults the video-sdk/windows skill in the partner-built Zoom plugin from Anthropic's knowledge-work-plugins repository.

**Option A: Win32.** If performance matters most, the skill points to Win32, which it rates best among Win32, WinForms and WPF. The app uses the SDK directly, and the Canvas API lets the SDK render video into an HWND, the app's window handle.

**Option B: .NET.** Suppose the team prefers C#. It then needs a wrapper in C++/CLI, which connects the native library to managed code. The skill's patterns, offered for wrapping any native library, answer four design questions:

1. *How do native types stay out of managed headers?* The wrapper holds them as `void*` pointers.
2. *How does a managed reference survive inside native code?* It is stored in `gcroot<T^>`, which stops the garbage collector from collecting it.
3. *How is the wrapper cleaned up?* It defines a destructor `~Class()` and a finalizer `!Class()` for IDisposable cleanup.
4. *How are arrays and buffers converted?* The wrapper combines `pin_ptr` with `Marshal::Copy`.

**Audio timing.** The team also applies the skill's rule for connecting audio. During join, it leaves audio disconnected:

```cpp
audioOption.connect = false;
```

It then calls `startAudio()` inside the `onSessionJoin` callback.